Kofi needs a graph of how much work flows through his company's short-lived runners per minute. The per-runner counters disappear whenever a runner exits, so he has been tallying log lines by hand.

His Claude Code self-hosted environment (public beta, Team and Enterprise plans) runs the on-demand orchestrator, the optional process that starts runners as sessions queue. It is long-lived, so its counter stays meaningful under `rate()`:

```text
rate(claude_code_self_hosted_orchestrator_spawn_hooks_total{result="ok"}[5m])
```

The counter goes up once for each successful `spawn-runner` hook, which makes it the series to use for throughput. One caution applies: it counts hook invocations, not sessions. Pre-warming and repeated spawns for the same session pull it away from the session count, so Kofi should not present it as an exact number of sessions. The series exists only on environments that run the orchestrator.